**I went looking for `client.beta.credentials` in the Claude Managed Agents SDK and came up empty. Where do credentials live, and is there anything for validating MCP OAuth ones?**

Credentials are nested under vaults, so the path in the beta Python and TypeScript SDKs is `client.beta.vaults.credentials`. It has seven methods: `create`, `retrieve`, `update`, `list`, `delete`, `archive` and `mcp_oauth_validate`. The last one is the MCP OAuth validation call you're asking about.

Go puts them on `client.Beta.Vaults.Credentials` as `New`, `Get`, `Update`, `List`, `Delete`, `Archive` and `McpOauthValidate`. Watch the capitalization in that final name, where only the first letter of each word is uppercase. Like the vault itself, a credential can be either deleted or archived.